The jurisdiction delta check is part of the vendor-agreement-review skill in Anthropic's claude-for-legal repository. It exists because a team's playbook applies one governing-law preference globally, while enforceability varies materially. Before accepting playbook positions at face value, Claude is told to compare the contract's actual governing law with the top divergences. When they conflict, it is to flag that the preferred position is unenforceable, restricted or subject to statutory override under that law, and to tag the flag `[jurisdiction — verify]`.